**Q: We pay for Claude Team annually. I want calendar reminders for when the API budget "starts over." One reminder or two?**

Plan on two, because two separate schedules are involved.

Your Console organization's monthly spend cap resets on the first of each calendar month. The API credits included with a Claude Max, Ultra, or Team plan follow a different clock: they refresh on the plan's billing cycle, and on an annual plan like yours they refresh monthly.

Those dates can differ, so fresh credits might land in the middle of a spend cap period. Usage paid with the credits counts toward the cap, which is why both dates deserve a reminder. The **Promotional credits** section of the Console Billing page shows the current credits with their amount and expiry date.